A developer-experience engineer keeps hearing that "everyone uses the AI assistant" and wants to show what that means: how often, for how long, and whether people keep what it proposes.

The usage metrics in the sample Claude Code Productivity Report, in Anthropic's `claude-code-monitoring-guide` repository, show a way to present this. A pie chart gives tool usage distribution across five Claude Code tools: Edit (356), MultiEdit (128), Write (73), Read (892) and Bash (204). Beneath it come the session count (42), the average session duration (28.5 minutes) and the tool acceptance rate. Acceptance appears once overall, at 78%, and then per tool: Edit 81%, MultiEdit 92% and Write 65%. Splitting it by tool exposes differences that the overall figure hides. All of these values are sample data, included to illustrate the format.